**Code review: limiting thinking cost on Claude Sonnet 5.5**

This Python SDK change was submitted to keep extended thinking, Claude's reasoning before its final answer, cheap and predictable on the Claude API:

```python
response = client.messages.create(
    model="claude-sonnet-5-5",
    max_tokens=4000,
    temperature=0.2,
    thinking={"type": "enabled", "budget_tokens": 1024},
    messages=messages,
)
thinking_chars = sum(len(b.thinking) for b in response.content if b.type == "thinking")
print(f"Thinking cost proxy: {thinking_chars}")
```

**Blocking: the `thinking` argument.** The `"enabled"` type with `budget_tokens` is the legacy form, and Claude Sonnet 5.5 answers it with a 400 error. A token budget does not exist on this model. Use adaptive thinking, where the model decides how much to think, and set `output_config={"effort": ...}`. Effort is the setting that trades depth of reasoning against latency and cost, which is what this change is after.

**Blocking: `temperature=0.2`.** Claude Sonnet 5.5 rejects non-default `temperature` values, and the same applies to `top_p` and `top_k`, with thinking or without it. Delete the line.

**Incorrect: the cost proxy.** Thinking is charged as output tokens, and the charge covers all of it. When thinking text is returned as a summary, its length does not measure what was billed. Read `response.usage.output_tokens`, which adds the full thinking to the final answer.

Suggested revision:

```python
response = client.messages.create(
    model="claude-sonnet-5-5",
    max_tokens=16000,
    thinking={"type": "adaptive", "display": "summarized"},
    output_config={"effort": "medium"},
    messages=messages,
)
print(f"Output tokens (thinking + answer): {response.usage.output_tokens}")
```